Replacing the tokens on a stored OAuth credential does not require a new credential in Claude Managed Agents (beta, header `managed-agents-2026-04-01`). Secret values are editable, so the existing record in the user's vault can take a new access token, expiry and refresh token. The Python method for this is `client.beta.vaults.credentials.update`:

```python
client.beta.vaults.credentials.update(
    credential.id,
    vault_id=vault.id,
    auth={
        "type": "mcp_oauth",
        "access_token": "xoxp-new-...",
        "expires_at": "2099-12-31T23:59:59Z",
        "refresh": {"refresh_token": "xoxe-1-new-..."},
    },
)
```

The call cannot change `mcp_server_url`, `token_endpoint` or `client_id`, since those fields are locked once the credential exists.